The `anthropic-priority-*` headers, such as `anthropic-priority-input-tokens-remaining`, signal Priority Tier eligibility on the Claude API by being present in a response. Their presence shows that the request was eligible for Priority Tier, even if it was over the limit. They are returned for `service_tier="auto"` requests to a model with a Priority Tier commitment. Priority Tier is the legacy prioritized service tier for organizations with an existing commitment.